**Telling what kind of block was interrupted**

To log whether a paused Claude response broke off in text, in thinking or in a tool call, read the type of the reported item. With the Resumable Messages beta, an interrupted `tool_use` block appears as `incomplete_tool_use`, `server_tool_use` as `incomplete_server_tool_use`, `mcp_tool_use` as `incomplete_mcp_tool_use`, `thinking` as `incomplete_thinking`, `connector_text` as `incomplete_connector_text` and `text` as `incomplete_text`. Logging code should tolerate unknown values, because the list can grow. An interrupted `redacted_thinking` block has no counterpart type. All of these items are found in `incomplete_content`.